`.claude-plugin/plugin.json`, the `skills/` folder, `README.md`, and `LICENSE` are the four items to look for in the zip that Claude produces when it exports a plugin for Anthropic's directory.

```
.claude-plugin/plugin.json
skills/
README.md
LICENSE
```

The first of these is the plugin's manifest. The check applies to a plugin made with Create with Claude in claude.ai or the Claude desktop app, and you do it after downloading the zip and before submitting.